The finance lead of a small manufacturing company has to judge whether the sales team's optimism about the quarter rests on anything. He wants to ask questions about open deals and get answers drawn from what customers said, not from a rep's memory. Sybill, a plugin in the Claude marketplace, addresses this need. According to Sybill's listing, a user who has connected Sybill to Claude can "ask anything" about sales conversations, deals and pipeline. The listing says the answers are grounded in four kinds of material: real call transcripts, AI-generated summaries, MEDDIC scores (a sales qualification measure) and CRM data (customer relationship management records). The condition is the connection, so he first adds the plugin through the "Add to Claude" link on Sybill's marketplace page. He can then ask Claude how a given deal stands or what was discussed in a sales conversation.